**Design and Slides (beta) in Claude Desktop**

Design and Slides are beta features that Claude Desktop v7.37095.0 (2026-11-24) added for third-party (3P) deployments. They let people make designs and slide decks with Claude and edit them in the app. Both were off by default. Turning them on takes `artifactsEnabled` and also `artifactsDesignEnabled`, `artifactsSlidesEnabled` or both.